**Resumable Messages: `succeeded` may mean paused**

With Resumable Messages in use, a request in Claude's Message Batches API can come back as `succeeded` while its turn is only paused and not complete. Continuing a paused turn depends on its resumption token, and that token can expire soon after the batch ends. Check each such result for a pause, and resume the turn promptly when you find one.